**Where do I see a member's current limit and spend while reviewing their increase request?**

*I'm writing a review screen on the Claude Enterprise Spend Limits API and would love to avoid a second lookup per person.*

Look at `spend_summary` on the request. A spend limit increase request whose `status` is `pending` normally carries this live summary, which shows the member's current effective spend limit (the one that applies to them) and their period-to-date spend.

Your screen has to handle `null` in two situations. On a `pending` request, `spend_summary` might be `null` if it could not be computed. On `approved` and `denied` requests it is always `null`, so a history view of resolved requests can't draw those numbers from this field.